Curators at a museum may move objects between galleries; gift-shop staff may not. The developer who connected the collections database to Claude is searching the connection's configuration for a list of permitted employees.

In Claude Enterprise, that connection is an MCP tunnel, which forwards requests along routes to MCP servers in the museum's network. Claude can call a route on behalf of any member of the organization, so the existence of a route says nothing about who may use it. A gift-shop employee's request can arrive at the collections server the same way a curator's does.

To limit which members use a server, restrict access on that MCP server. Require OAuth there, since the tunnel doesn't authenticate to MCP servers, and have the collections server grant the object-moving tools to curators and refuse other members.